**Failure modes and what stops them in Claude for commerce**

Claude for commerce is an open-source reference blueprint with a customer-facing shopping agent and a merchant agent for store operators. The table lists four things that could go wrong in a commerce conversation and the part of the design that addresses each.

| Risk | Agent | Control |
| --- | --- | --- |
| A made-up product ID lands in the cart | Shopping | Cart writes accept only IDs returned by a catalog or order tool in the same session. |
| A purchase happens without the customer's confirmation | Shopping | The agent fills the cart, and checkout stages a summary that the customer confirms in the app. |
| A price or listing changes without review | Merchant | The proposal becomes a staged change that waits for a person's approval outside the conversation. |
| A change breaks store limits by the time it goes live | Merchant | Guardrails run at staging and run a second time at application. |

Some rows carry further detail. The grounding rule reaches beyond the cart: whatever the shopping agent says about products, prices, availability, or store terms comes only from tool results in the conversation. For a hosted checkout, the back end returns the URL and the host renders it, so the link never passes through the model.

A staged change is a proposed write with a server-generated ID, displayed to the operator as a preview card. Listing updates, price changes, inventory actions, promotions, and campaigns all take this form. Typing an approval in chat has no effect on any of them.

The guardrails checked at both points include maximum price move, promotion depth, restock size, campaign budget, and protected fields.